`multiagent` is an optional field of type object on the agent object in Claude Managed Agents. It configures three things: subagents, dynamic workflows and the advisor. The field sits at the top level of the agent, alongside `name` and `model`, but unlike those two it is not required when the agent is created.